Social studies is the one subject for which Claude must stop and ask the teacher's state if none has been detected. The other three continue on national default standards: NGSS for science, CCSS for both math and ELA. In those cases a single footer on the teacher plan offers to re-anchor the standards should the teacher be in Texas, Virginia, Oklahoma or another state with a distinct framework. This fallback is defined in `k12-lesson-differentiation`, a skill in Anthropic's anthropics/k12-teacher-skills repository.